When an agent on Claude Managed Agents produces a file in its cloud container, the user needs a way to fetch it. Anthropic's "Ship Your First Managed Agent" workshop demonstrates the route with a postmortem PDF, which ends up behind a download button in the dashboard. The Files API returns whatever the agent has written to one location, and that location is the directory below.

```
/mnt/session/outputs/
```